The trace URL of a Claude Managed Agents session follows the pattern `https://platform.claude.com/workspaces/default/agents/sessions/<session ID>`. Its last segment is the session's ID, which the Go SDK returns as `session.ID` from `client.Beta.Sessions.New`. The word `default` fits an API key in the Default workspace; for a key in any other workspace, that workspace's ID takes its place.

```go
fmt.Printf("Trace: https://platform.claude.com/workspaces/default/agents/sessions/%s\n", session.ID)
```